**Prerequisites for "Multi-agent teams under latency pressure and budgets"**

This Claude Cookbook recipe requires Python 3.11 or newer, the `anthropic` and `python-dotenv` packages, some API credit, and a Claude API key in `ANTHROPIC_API_KEY` or a `.env` file. It assumes comfort with async/await Python (tasks, events, timeouts) and familiarity with the Messages API tool-use loop: a model turn, its tool calls, and the tool results sent back. The client is the asynchronous one.

```python
%pip install -qU anthropic python-dotenv

import anthropic
from dotenv import load_dotenv

load_dotenv()
client = anthropic.AsyncAnthropic()
```